Custom API sync for a Zoom Virtual Agent knowledge base requires that knowledge base's ID. To locate the ID, open AI Management in Zoom and look in the Knowledge Base settings. The Zoom plugin's virtual-agent skill, part of the anthropics/knowledge-work-plugins GitHub repository, stores this value in a variable named `ZVA_KB_ID`, which appears under its Knowledge Base API Automation heading.